**How can I tell from a Claude API response whether prompt caching did anything?**

Read the `usage` object that comes back with the response. Prompt caching reuses an already processed prompt prefix, and three fields report that activity for the request:

| Field | What it counts | Price |
|---|---|---|
| `cache_creation_input_tokens` | Tokens written to the cache | About 1.25× write premium |
| `cache_read_input_tokens` | Tokens served from the cache | Discounted, and the rate differs by model |
| `input_tokens` | Tokens processed without caching | Full price |

A nonzero `cache_read_input_tokens` shows that the request got a cache hit, while a nonzero `cache_creation_input_tokens` shows that you paid to store tokens for later requests.